**Q: Experienced PM here, reviewing a colleague's survey write-up. Which errors does Anthropic's synthesize-research skill warn about?**

The synthesize-research skill in Anthropic's product-management plugin lists five common mistakes. One is reporting averages without distributions. Another is ignoring non-response bias, since the people who did not respond may be systematically different. A third is over-interpreting small differences; the skill calls a 0.1 point change in NPS "noise, not signal." The fourth is treating Likert scales (agreement ratings) as interval data, because the difference between "Strongly Agree" and "Agree" is not necessarily the same as the difference between "Agree" and "Neutral." The last is confusing correlation with causation in cross-tabulations.